`IAuthService` is a Level 1 (root) service in the Zoom Windows Meeting SDK, and it is the starting point for presence and contacts features. The singleton hierarchy guide in the partner-built Zoom plugin (Anthropic's knowledge-work-plugins repository) gives a path of two getter calls: first `GetNotificationServiceHelper()`, then `GetPresenceHelper()`. In the guide's tree, these steps correspond to `INotificationServiceHelper` at Level 2 and `IPresenceHelper` at Level 3.

```
IAuthService → GetNotificationServiceHelper() → GetPresenceHelper()
```